Fast mode requests should be checked when Messages API code moves to Claude Opus 5.6 from Claude Opus 5.5, 5, or 4.6. Effort has a separate step with a longer list of starting models: set the level explicitly if you come from Claude Opus 5, 4.8, 4.7, 4.6, 4.5, Claude Sonnet 5.5, or Claude Sonnet 5. Code on Claude Opus 5 or 4.6 appears in both lists and needs both steps.